**Q: I run the same kinds of jobs in Cowork every week. How can I work out which effort level suits them without guessing?**

Test it on the work itself. The same method applies in Claude Chat and Cowork:

1. Run a task you do regularly at Claude's default effort level.
2. Note how long it took, how complete the answer was and how much you had to revise.
3. Run the task again at one effort level lower.
4. Compare the results, and do so across three different task types.

Since effort sets how thoroughly Claude works before answering, and lower effort uses less of your usage limit, the comparison shows where the cheaper level is good enough.